**Q: I run a consulting delivery team and someone mentioned an Anthropic webinar with the Claude Code lead. What is it, and do I have to catch it live?**

You don't, because it is available on demand. The Anthropic webinar is titled "Claude Code for Service Delivery: Learn from Boris Cherny, Head of Claude Code," and it is dedicated to professional services delivery teams like yours. Boris Cherny leads the session, and part of it is set aside for Q&A with him about the latest on Claude Code. Two other Anthropic speakers are featured alongside him: Janak Sevak from Applied AI and Katey Gama from GTM, Industries.